**Making Claude Tag DMs work for everyone on Enterprise Grid**

Pairing only one workspace of a Slack Enterprise Grid with a Claude organization leaves users homed in other workspaces with DMs that redirect to setup instructions. The remedy is to pair the whole Grid. That requires the command `@Claude connect` to come from a Grid Org Owner or Org Admin, whose reply from Claude contains two codes. One begins with `workspace_` and is the wrong choice here. The Grid-wide code to redeem during Claude Tag pairing is the one that begins with `enterprise_`.